Over the school holidays, office manager Lucia had the weekly timetable-checking agent put on hold. A report now shows future run times for it anyway, and she worries that it will start up while everyone is away.

The report draws on the Anthropic Terraform provider's `anthropic_beta_deployments` data source, which lists Claude Managed Agents deployments. There, `items.schedule.cron.upcoming_runs_at` is a list of up to 5 timestamps of upcoming cron occurrences. It is non-empty for both active and paused deployments. For a paused one, it reflects what the schedule would do if unpaused. The list becomes empty once the deployment is archived, which is when `archived_at` is set.

Future timestamps alone therefore don't show that a deployment is running. Lucia checks the deployment's `status`, finds `paused`, and reads the listed times as what would happen after unpausing.